# Worked example: three tool calls in a Managed Agents session on Amazon Bedrock

A client reads the session event stream of the beta Claude API on Amazon Bedrock. The agent has two custom tools, which the client runs, as well as built-in tools.

**Call one.** A `BetaManagedAgentsAgentCustomToolUseEvent` arrives with `evaluated_permission` showing `allow`. The client runs the tool immediately and sends `user.custom_tool_result`. Waiting for `session.status_idle` would be a mistake here: the session stays `running` while other work remains, and an idle event for this call might come far later or not at all. Had the decision been `ask`, the client would have sent `user.tool_confirmation` right away. With `deny`, it would have left the tool unrun.

**Call two.** Another custom tool use event arrives, this time without `evaluated_permission`. The client sees no decision, and the server may have refused the call, so it records the id and holds off. Later a `session.status_idle` event arrives with that id in `stop_reason.event_ids`, and only then does the client run the tool. If no idle event had ever listed the id, the tool would have stayed unrun.

**Call three.** The agent makes a memory tool call. The service runs it, so the result appears as `agent.tool_result`, the event for calls that the service ran or ended itself, including built-in tool calls that were interrupted or denied. A call sent to the sandbox would normally have produced `user.tool_result`, even if the sandbox failed to start or stopped answering. The client only reads these two events and cannot send either of them.